Admin consent in Microsoft Entra approves the permission that Claude for Intune uses to work with Microsoft Intune app protection, and every organization needs it. Claude for Intune is the managed version of Claude for iOS on Enterprise plans. Missing consent is the less common reason employees are signed out right after signing in; the more common one is that no app-protection policy applies. Once an Entra admin has granted consent, employees should delete Claude for Intune, reinstall it, and sign in again.